A cold email, an enterprise proposal and a LinkedIn post call for different levels of formality, energy and technical depth, yet all three should sound like the same company. The rule that reconciles these needs is to hold voice fixed and let tone shift with the context, with those three qualities adjusting automatically. Tribe AI's Brand Voice plugin for Claude Cowork applies that rule in its enforcement feature, run with `/brand-voice:enforce-voice`.